**HTTP 403 when removing an RBAC Group member**

Among the endpoint-specific errors for removing a User from an RBAC Group in the Claude API, one uses HTTP status 403. After a 403 from the beta Remove RBAC Group Member endpoint, a client can check `error.details.error_code` in the response body for that code, which is `sandbox_egress_restricted`. The general HTTP errors that any method can return remain possible too. The RBAC Groups API is restricted to Claude Enterprise organizations, and membership of `"scim"` groups, provisioned by an identity provider, cannot be changed through it.